While designing tables for a hotel guest-messaging product, a developer adds one called `approvals`, with a new row for every batch of messages that a hotel chain agrees to pay for. She expects to ask the chain again each time.

Linked billing, part of the beta Claude Platform OAuth service, doesn't work per batch. A customer approves the developer's OAuth app once, and that approval creates a connection: the tie between the customer's Claude organization and the app. The connection stays in place until the customer or the developer ends it.

Her data model gets simpler, with one connection for each linked hotel chain. The product still has to allow for a connection ending, since the chain can end it as well as she can. Behavior can change while the service is in beta.